**Revoking an API key: the first response to a suspected compromise**

Revoking a Claude API key means deleting it in the Claude Console. Anthropic recommends this step immediately whenever you suspect that a key may be compromised. The recommendation is triggered by suspicion, so it applies before a compromise has been confirmed. Revocation takes place on the Claude Console's API keys page at platform.claude.com/settings/keys, where the menu beside each key contains the "Delete API key" option.